Fatima writes automated tests for an admin dashboard. After a removal request succeeds, the dashboard shows "content removed," and she questions whether that label is accurate at that moment.

The request goes to Delete Code Artifact in Anthropic's Compliance API, which permanently deletes a Code Artifact and all its versions:

```
DELETE /v1/compliance/apps/code/artifacts/{artifact_id}
```

A 200 response from this endpoint means that the deletion is initiated and the Artifact is claimed. Content removal completes asynchronously, so the work may not be finished when the response comes back. The dashboard's label claims more than the status code establishes, and Fatima asks for it to read "deletion initiated." The asynchronous finish does not make the action reversible: the deletion is destructive and cannot be undone.